**`"stream": true` and server-sent events**

Adding `"stream": true` to a request that creates a Message switches the Claude Messages API to incremental delivery. The response then arrives as server-sent events (SSE). Every event has two parts: a named event type and JSON data that goes with it.

```json
{
  "model": "claude-opus-5-6",
  "max_tokens": 1024,
  "messages": [{"role": "user", "content": "Hello"}],
  "stream": true
}
```

One event from such a stream looks like this:

```sse
event: message_stop
data: {"type": "message_stop"}
```